**A penny against a quarter on 101,000 cached tokens**

One cent ($0.010 USD) paid for the prompt side of a request that carried a mid-conversation system message or a per-message effort change. A quarter ($0.25 USD) was charged for a system prompt edit, which can also fail with a 400 on the Claude API if earlier thinking is sent back, and $0.20 USD for a top-level effort change. Anthropic recorded these list prices in October 2026 on a cached 101,000-token Messages API conversation with Claude Sonnet 5.5.